**Passing a session token and workspace on Claude Platform on AWS**

When the beta Create Environment call runs on Claude Platform on AWS, the reference example passes the AWS session token and the workspace ID as request headers instead of placing them in the URL or body. It keeps `Content-Type: application/json`, `anthropic-version: 2026-10-21` and `anthropic-beta: managed-agents-2026-04-01`. The token is sent as `x-amz-security-token: $AWS_SESSION_TOKEN`, and the workspace is identified with `anthropic-workspace-id: $ANTHROPIC_AWS_WORKSPACE_ID`.